**I set a project tag with the Claude Admin API and the call succeeded, but my report still shows the old value, and some usage has no value at all. Is tagging broken?**

Timing is the first thing to rule out. With project tags, a beta feature (beta header `ce-project-tags-2026-10-09`), a report may not reflect a recent change yet. If you changed the tag recently, check the report again later.

When the change isn't recent, a previous value or a missing value has three possible causes to check:

* The usage came before the tag was set.
* The usage has no project.
* The project was upgraded.